Can the Claude API reach the MCP (Model Context Protocol) server, and is that server remote? A Go developer can use those questions to choose how the server's tools get to Claude. When the application makes the connection, for example to a server run through `exec.Command("mcp-server")`, the Go SDK's `mcp` package converts that session's tools for the beta tool runner. When both answers are yes, the feature to look at is the MCP Connector.